# Decision guide: asking Claude Science for an animation or another interactive view

With Claude Science added to Claude, you can ask for visual results that open in an interactive viewer next to the chat. These questions settle what to request and where.

**Does the data change over time?** If it does, an animation fits. Attach the data and ask for one, as in "Animate how these cells close the wound." If you have no such data to attach, the other starting point is a simulation: ask Claude to run it, then ask for the animation.

**Is motion not what you need?** Animation is one option among several. Claude Science also takes requests for an interactive chart, a network, a 3D view, or a map.

**Are you working in a project?** A chat in the new version of projects (beta) can't give you an animation. Start a chat outside the project and make the request there.

**Which device is in front of you?** On a phone or tablet, the result arrives as a picture or as its text. Exploring it requires opening the chat on a computer.

**Will anyone else see the result?** Animations, charts, networks, 3D views, and maps all carry the data that they display inside the file. Review the file first, whether you plan to share the entire chat or only a single result.